**Could someone give me a concrete example of counting preserved-thinking breaks? The abstract rule isn't clicking.**

Take a ten-turn conversation on a Claude model with preserved thinking, such as Claude Mythos 5.2, sent through the Claude API in `drop_block` mode, where invalid thinking blocks are removed and reported in `input_transformations`. Your code edits the history once, at turn 3. The invalidated reasoning is replayed in every request that follows and fails the check each time, so eight responses carry dropped-block entries. The correct count for that conversation is one break. Eight measures how often the stale reasoning was resent, while one is the number of edits you have to find and fix in the code that builds your requests.